# Design note: moving Claude Science from Cowork tasks to chats

**Context.** Our Enterprise organization has used Claude Science (beta), Claude's scientific research tooling, in Cowork only. We are considering turning on the **Chat and Cowork unified** setting.

**What moves.** With the change, Claude Science shifts from Cowork tasks to chats. Members keep the ability to open their earlier tasks. To carry one forward, a member adds that task's files to a new chat.

**What members gain.**

- Saved API keys and editable plans, neither of which is included in Cowork only.
- Link sharing. Today a researcher sends teammates the files; afterward they share a link to the analysis.
- Continuity with the standalone Claude Science desktop app, which has closed. The unified setup lets people pick up that work where they left off, whereas Cowork only requires downloading the files and starting a new task.

**Effect on exports.** On Enterprise plans with the Compliance API turned on, members' Claude Science chats are retrieved through the same chat endpoints that serve other chats in Claude. An export job that pulls only sessions from the standalone desktop app will miss Claude Science chats from Claude until the chat endpoints are added to it. The chat endpoints leave some content out, and Cowork sessions are retrieved as session transcripts.

**Actions.**

1. Tell members how to continue an old task in a new chat.
2. If the Compliance API export covers only standalone-app sessions, add the chat endpoints.